# Self-test: authentication headers on the Claude API

Answer each question about Developer API keys, the secrets created in the Claude Console for calling Claude, and then read the solution.

**1. A raw HTTP request to `POST /v1/messages` includes both `Authorization: Bearer YOUR_API_KEY` and `x-api-key`. Is it written correctly?**
No. Either header can carry the key, with `x-api-key` being the legacy choice, but a request should send just one. A correct header set is `Authorization: Bearer YOUR_API_KEY`, `anthropic-version: 2026-10-21`, and `content-type: application/json`.

**2. You exported `ANTHROPIC_API_KEY` with a key scoped to one workspace. Which Claude Platform documentation samples run unedited?**
SDK samples, CLI samples, and cURL samples that send `x-api-key`. All of them read that variable. With a key scoped to the organization, each Claude API sample would also have to name a workspace.

**3. Which samples need an edit, and what is it?**
The cURL samples built on CLI sign-in. Swap the first line below for the second:

```text
Authorization: Bearer $(ant auth print-credentials --access-token)
Authorization: Bearer $ANTHROPIC_API_KEY
```

**4. With an organization-scoped key, should an HTTP wrapper attach `anthropic-workspace-id` to everything it sends?**
No. Every Claude API request needs that header to name a workspace, while Admin API requests refuse it and must go without.

**5. A request sets `anthropic-workspace-id` to the workspace's display name, "Research". What comes back?**
A 400 `invalid_request_error` with the message `anthropic-workspace-id header must be a valid workspace ID.` The header takes an ID such as `wrkspc_01AbCdEfGhJkLmNpQrStUvWx`.